**Reasoning puzzle: who turned Claude on?**

*Given.* An organization uses the Claude Tag API (beta, for Claude Enterprise organizations only). Its Slack defaults turn Claude off. Stored-value reads of the channel #logistics and of its workspace both show `"enabled": null`. A read of #logistics with `include_inherited=true` shows `"enabled": true`.

*Step one: interpret the nulls.* In stored values, `null` says that the level holds nothing for the setting. The inherited read resolves it, and there `enabled` and `guest_policy` always have a value.

*Step two: consult `sources`.* Every channel or workspace object includes it (`Sources` in C# and Go). In the stored reads the source for `enabled` is `null`, because nothing is set. In the inherited read it names the level that sets the value, or is `{"type": "default"}` when no level does.

*Step three: eliminate candidates.* Three source types point to a channel. `slack_channel` would mean #logistics itself, which stores nothing. `slack_parent_channel` is the parent of a code channel (a channel started from another one), and a parent contributes only instructions and the environment. Both types use `slack_channel_id`. The third, `slack_grid_channel`, carries a `slack` field with Slack's own `workspace_id` and `channel_id`. None of these ID fields is ever `null`.

*Answer.* The source is `slack_grid_channel`. The channel is also set up under another workspace of its Enterprise Grid, with `true` stored there. That `true` overrides the Slack defaults because neither the channel nor its own workspace sets `enabled`. It is the only setting inherited between workspaces this way.

*Caution.* In channels shared across workspaces, Claude might follow the Slack defaults alone, and no response reveals that. Here Claude could be off despite the `true`.